When a call to create a message on the Claude API (`POST /v1/messages`, beta) fails with HTTP status 503, look in the response body at `error.details.error_code` to identify the specific error. The endpoint has four codes tied to 503: `storage_not_ready`, `cmek_key_unreachable`, `authorization_check_unavailable` and `authorization_check_inconclusive`. A streaming request receives this status only when it is refused before the stream has started, and general HTTP errors remain possible on any call.